At a travel-booking company, a developer notices that an itinerary agent made some odd tool calls this afternoon. The agent runs on a self-hosted Claude Managed Agents server where Claude reviews sessions once a day, and the developer would like a review now, without waiting for the next daily one.

Risk detection, the feature that performs those reviews, can be started by hand. In the console on the server, click **Run check** to check now.

In a check, the server sends each new or changed session and the agent's setup to Claude, and Claude sends findings back. If the itinerary agent's session is flagged, the finding shows what the agent did, the evidence, and a recommended fix. Checks are billed to the organization.